One total is what the chief financial officer of a toy and games group wants: Claude usage and cost for all its brands together. The developer's draft design loops over a separate credential for each brand's organization and adds up the results.

A `read:analytics` key at the parent organization level replaces the loop, because it reports usage and cost across the parent organization. It is available only with Centralized Management, and the parent organization needs at least one organization on the Claude Enterprise plan.

A parent organization owner or admin creates it:

1. Open the API keys page of admin.claude.com (https://admin.claude.com/api-keys), under **Identity and access**.
2. Click **Create key** and name the key.
3. Select the `read:analytics` scope.

A key made in claude.ai wouldn't serve here, since it works for its own organization only.